**App and screen control on Linux in the Claude desktop app**

Someone who wants Claude to control apps and the screen from the Claude desktop app can't do so on Linux, where the app is in beta. The gap applies to Linux as a platform, so it holds on Ubuntu and Debian and on both x86_64 and arm64, and it isn't a sign of a faulty installation. The name of this missing capability is Computer Use.